`github.com/anthropics/anthropic-sdk-go/v2/aws` is the Go SDK package for Claude Platform on AWS, where the platform-specific client is in beta. What it replaces depends on the Amazon Bedrock integration a project comes from. For `bedrock-mantle`, the earlier package is `github.com/anthropics/anthropic-sdk-go/v2/bedrock`. For `bedrock-runtime`, the integration with the InvokeModel and Converse APIs, the earlier package is `github.com/anthropics/anthropic-sdk-go/bedrock`, a path with no `/v2` segment.